Knowing who operates a tool is different from knowing what it can access. An AI security server that judges Claude's tool calls through Inference hooks (Claude Enterprise only) gets the first kind of information and not the second. A label such as `"platform"` or `"client"` points to the party running or providing the tool, so a rule shouldn't read it as a description of the tool's reach. That operator information is the `tool_info` object found on every `tool_use` block in a tool call frame.